**Batch limit versus advisor step: coverage by starting model for Claude Sonnet 5.6**

The batch limit and the advisor step in a Claude Sonnet 5.6 migration cover nearly the same starting models. Limiting batch requests to 128,000 output tokens applies to Claude Sonnet 5.5, Claude Sonnet 5, Claude Sonnet 4.6, and Claude Haiku 5.5. Replacing an advisor that the model rejects, and expecting encrypted advice, applies to those four and to Claude Haiku 4.5. Neither step is listed for Claude Sonnet 4.5 or Claude Sonnet 4.